If a user attaches a document to a governed prompt in a Claude Enterprise organization, the AI security server evaluating that prompt can read text extracted from the attachment, yet the prompt's frame gives it no raw file bytes or raw image bytes. System prompts are absent too. These limits define the prompt and tool call frames of Inference hooks, which otherwise expose message text, tool calls and tool results to the server.